The treasurer of a farming cooperative wants a year-end slide showing what each division spent on Claude in December 2026, whether in claude.ai projects, chats, or Claude Code and Cowork sessions. The co-op's developer works in Python and labels spending with the tag key `cost_code`.

One Usage and Cost Analytics API call in the Python SDK returns it. The developer sets `ANTHROPIC_API_KEY` to an Analytics API key, creates the client with `anthropic.Anthropic()`, and groups by the tag:

```python
client = anthropic.Anthropic()

rows = client.beta.organization.analytics.cost.list(
    starting_at="2026-12-01T00:00:00Z",
    ending_at="2027-01-01T00:00:00Z",
    group_by=["tags.claude_apps[cost_code]"],
    limit=1000,
)
```

The rows hold December's cost for each `cost_code` value across projects, chats, and sessions, with amounts in cents. Because the grouping includes chat and session tags, this report is a beta feature, available to eligible Claude Enterprise organizations.